**Q: I belong to two Claude organizations, my employer's and a client's. Whose help contact am I looking at in my account settings?**

You're seeing the contact for the organization you're currently using. While you're in your employer's organization, "Your organization's help contact" in Settings > Account shows the employer's contact, and while you're in the client's, it shows the client's.

The internal help contact is a Team and Enterprise plan setting that names the person or team to ask about access, seats, and features that organization manages. If the organization you're using hasn't set one, its Primary Owner's name and email appear instead. Before emailing about a seat, confirm which organization you're in.